**I'm new to async tools. I told Claude the tests were running, and now they've finished. How do I hand over the output?**

Send a late result, which is a second `tool_result` block for the same call. On the Claude Messages API, you add it to your next `user` message and give it the `tool_use_id` of the earlier call, the one you first answered with `status: "running"`. That ID ties the output to the original call. A final result doesn't need a `status` field, so you can omit it:

```json
{
  "type": "tool_result",
  "tool_use_id": "toolu_01",
  "content": "Job 12: FAILED test_login"
}
```

If Claude's last response was a `wait` call, the same message also carries the ordinary `tool_result` that answers it.